A farm equipment dealer tested its troubleshooting assistant on the Claude API with Claude Opus 5.6, adding service bulletin rules partway through chats. Production will run on Amazon Bedrock, so the developer checks whether the same setup carries over.

Those added rules are mid-conversation system messages, and Amazon Bedrock lists them for the Messages API only. The models there are Claude Fable 5.1 and 5, Claude Mythos 5.1 and 5, Claude Opus 5.5, 5 and 4.8, Claude Sonnet 5.5, and Claude Haiku 5.5. Four models that have the feature on the Claude API are missing: Claude Fable 5.2, Claude Mythos 5.2, Claude Opus 5.6 and Claude Sonnet 5.6.

The dealer can switch to a listed model such as Claude Opus 5.5. Amazon Bedrock (`bedrock-runtime`) is a separate listing, and it does include Claude Opus 5.6, through InvokeModel only (not Converse).